**Q: Which span attributes hold agent and memory IDs in Anthropic SDK traces? I guessed `gen_ai.memory.id` and found nothing.**

The memory ID is under `gen_ai.memory.record.id`. On the Anthropic SDK's OpenTelemetry spans for requests, three string attributes in the `gen_ai` namespace cover these resources, each on its own group of methods:

- `gen_ai.agent.id` is the agent ID, on the agent methods.
- `gen_ai.memory.store.id` is the memory store ID, on the memory store methods.
- `gen_ai.memory.record.id` is the memory ID, on the memory methods.

To find the SDK calls that concerned one memory, filter on `gen_ai.memory.record.id`. For calls to the memory store methods, use `gen_ai.memory.store.id`.